A property-management startup has an agent on Claude Managed Agents that drafts replies to tenant maintenance tickets. The team wants a single yes-or-no function: was this turn declined by a safety classifier, so that a person should pick up the ticket?

Such a decline is called a refusal. It ends the turn, and the `session.status_idle` event reports it. The rule for Claude Managed Agents is to treat the turn as refused when `stop_reason.type` or `stop_details.type` is `refusal`. The two conditions are joined by "or", since one field may show the refusal without the other.

This Python function takes the idle event as a parsed JSON dictionary:

```python
def turn_was_refused(event: dict) -> bool:
    reason = event.get("stop_reason") or {}
    details = event.get("stop_details") or {}
    return reason.get("type") == "refusal" or details.get("type") == "refusal"
```

The `or {}` guard matters because `stop_details` is `null` on turns that weren't refused. A `True` result routes the ticket to staff.